Testing a crossword-archive crawler on `claude-haiku-5-5`, a developer simulated four blocked ad redirects and five pop-up alerts in one step. He then searched the structured tab summary for nine entries and found none.

He looked in the wrong place. With the browser toolset in the Claude Python and TypeScript SDKs (beta), a driver does list `BetaNavigationRefused` and `BetaDialogDismissed` entries in `state_changes`, but those two aren't API state changes. The SDK turns them into text that sits outside the `browser_state` block. All refused navigations collapse into a single line, and that line contains no URL. Dismissed dialogs get a line apiece for the first three, followed by a count of the rest.

For his test, Claude reads one line covering the four redirects, three lines for the first three alerts, and a count of the other two.